**One firewall rule that lets in too much**

Marco, a network administrator at a logistics firm, wanted his team's Claude Code runners to connect without fuss, so he wrote a single rule that permits all internal traffic to the proxy host. Sessions worked at once. Later he wondered who else could now connect.

His worry is justified. Runners connect to the self-hosted Agent Proxy through its listener, and a broad rule that allows internal traffic can expose that listener to the whole network. This is one of the things that often go wrong in an Agent Proxy setup, and it is worth checking even when sessions run normally.

The fix is to narrow the rule. Marco should find the runners' real source range and allow only that range to reach the Agent Proxy's listener.